**Briefing for business experts: reviewing `BUSINESS_RULES.md`**

The Code Modernization plugin for Claude Code extracts business rules from a legacy codebase and records them in `BUSINESS_RULES.md`. Its README suggests one business expert per domain as the reviewer of that file, with the `modernize-review` command coming afterward.

**Where to begin.** Start with the P0 rules, which are the critical ones, and with the list of questions that closes the file.

**How the file is organized.** Each rule corresponds to one business decision, not to one branch in the code. Headings always follow this pattern:

```
### RULE-NNN: <name>
```

**How far to trust it.** A model performs the extraction, so two runs can find different rules. The README's advice is to treat `BUSINESS_RULES.md` as reviewed output and not as a deterministic build artifact.

**How the extraction runs.** On Claude Code builds with the Workflow tool, the `extract-rules` step shards by module and asks before launching a big run. If a run stops, it resumes in the same session with its run ID, and finished agents replay from the journal.

**An optional place to review.** The plugin's live progress pane, an early-access panel beside the transcript, is available when Claude Code is started with `CLAUDE_CODE_ENABLE_FUNCTION_HOOKS=1 claude`. Its commands are typed bare, without the plugin prefix. `/modernize-review-pane` is the one for reviewing flagged rule cards in the pane. The other two are `/modernize-panel`, which shows or hides the pane, and `/modernize-sign`, which fills in the plan's approval block.